**`Ctrl+]` and the `⧉` pill in Claude Code**

`Ctrl+]` reopens the most recent artifact of the current Claude Code session. An artifact is a live page that the session has published to claude.ai. The `⧉` pill below the prompt tells you what the session has published: it displays the artifact's name, or a count when there are several. In fullscreen mode the pill is clickable, and clicking it opens the `/artifacts` list.